The inventory-planner skill in Anthropic's small-business plugin has a firm rule for an order that still falls short of a vendor's minimum when the vendor will not ship. Claude is to show the owner what clearing the minimum would add in excess units, excess dollars and excess days of stock, all three every time, and then leave the decision to the owner. The reference states the prohibition directly: "Never silently round an order up to a vendor minimum."